**Q: My habit is to put the cache marker on whatever comes last in `messages`. With Claude's `clear_at` reminders the last item is the system message, so the marker goes there, right?**

No, the Claude API rejects that with a 400. A `role: "system"` message carrying `clear_at: "next_user_message"` (beta `mid-conversation-system-clear-at-2026-08-21`) is not cache-eligible, so it cannot hold `cache_control`. Put the breakpoint on the user turn just before it:

```json
"messages": [
  ...history,
  {"role": "user", "content": [
    {"type": "text", "text": "Next file, please.", "cache_control": {"type": "ephemeral"}}
  ]},
  {"role": "system", "content": "Report changed line numbers.", "clear_at": "next_user_message"}
]
```

The reminder renders for one turn. After that it stays in the transcript in a cleared state, where it costs no input tokens yet still counts as part of the prefix. Keep sending it on later requests.